The `daily-production-report` floor schematic in the Claude for Manufacturing plugin is not a live display. It sits below the report's freshness banner and carries its own line: "State as of the last export, [timestamp]. Not live." When an export is missing, that fact is the banner's first row, and the machines on the schematic show "no data" rather than yesterday's numbers.